Priya sells handmade ceramics online, and some of her mugs have stopped appearing in shopping ads. She already uses Claude for daily work and would like to track down the cause there, without moving between several ad dashboards.

The Claude marketplace lists a plugin for this job, called Windsor.ai for Shopping Feeds. Its listing says it is for finding and fixing product feed and Shopping ads problems from Claude through Windsor.ai. A product feed is the product data that a shop supplies to shopping platforms, and the plugin can show which products are disapproved or demoted and why.

Priya installs it with the "Add to Claude" button on the listing page. She can then run its `/feed-issues` command, which groups affected Google Merchant Center products by issue and gives the fix for each.